Someone at a museum pasted the secret for its private connection to Claude into a public chat. The developer has stopped the local services but worries that the leaked value could still be accepted, and looks for a way to cancel it.

On Claude Platform, that secret is the tunnel token of an MCP tunnel, a research preview feature that connects Claude to MCP (Model Context Protocol) servers. Archiving the tunnel has two effects: it invalidates the tunnel token and detaches the domain. The developer can archive in the Claude Console from the **MCP tunnels** list, or over the API instead. In the breach response order, archiving follows stopping the stack and detaching the upstream MCP servers. The museum then reports the suspected compromise to Anthropic support and re-provisions a fresh tunnel. Claude Enterprise has its own steps for this.